A chat application built on Claude may leave its users looking at a loading spinner for 10 to 30 seconds, because that is how long generating a full answer can take. Developers who want people to start reading sooner can show the answer in chunks, each one displayed as Claude writes it. The Claude API feature that makes this possible is called response streaming.